Thinking is generally offered as a stable feature, and it lets Claude reason before answering. The platforms where it is stable are the Claude API, Microsoft Foundry, Claude Platform on AWS, Amazon Bedrock, Amazon Bedrock (bedrock-runtime), Claude Models on Google Cloud (Anthropic managed), and Claude Models on Google Cloud (Google managed). Thinking is also eligible for zero data retention (ZDR), with restrictions that apply to Covered Models.